Every `402` in a Python genealogy-report builder shows archivists the same message, because the handler stops at the exception class. Some of those messages are wrong.

With linked billing (Claude Platform OAuth, beta, Claude API), where customers' Claude organizations pay for requests, the Anthropic SDK raises a class per HTTP status: `PaymentRequiredError` for `402` and `PermissionDeniedError` for `403`. Outside Go, each class covers every error with its status, so the handler must go on to read the code.

```python
try:
    send_billed_request()  # your own function
except PaymentRequiredError as err:
    handle_402(err.error_code)
except PermissionDeniedError as err:
    handle_403(err.error_code)
```

In TypeScript the property is `errorCode`. If the builder streams replies, it needs one more check, because `linked_organization_billing_unavailable` can also arrive inside a streamed reply.